**Is the Netskope integration for Claude generally available?**

*We're a Netskope One shop, and I assumed the Claude connector was generally available like any other. Did I get that wrong?*

It is available in private preview, so don't treat it as generally available. Netskope's integration uses the Claude Compliance API, which lets security platforms monitor Claude activity, to connect Claude Enterprise directly to the enhanced AI security features of the Netskope One platform. That gives you asset, identity, and activity visibility, policy enforcement, data security, and security posture management within the workflows your security and compliance teams already rely on. The Netskope setup guide describes the connection, and your organization's Primary Owner must enable the Compliance API first.